**Our eval for a Claude API app passed review: the cases are good, the harness is clean, the grader is calibrated. Can we start paying for full runs?**

One check remains: whether the eval can detect the change you care about. An eval can be correct in task design, harness, cost and latency metrics, and grader, and still be useless for your decision because it lacks the resolution to see the effect. If run-to-run noise is larger than the improvement you hope to find, a real gain looks the same as chance.

Check detection power before the first full pass, and again before round 1 of a hillclimb (repeated rounds of changing a prompt or configuration to raise the score). Finding the problem after several paid rounds is the expensive way to learn it.